**Starting from a ready-made workbook in Claude for Sheets**

Someone beginning with Claude for Sheets did not have to build a workbook from scratch, because Anthropic had already prepared one. Copying it gave the user a starting point. The evaluation questions in the Claude Cookbook guide "Retrieval augmented generation", dated July 2, 2024 and covering Claude 3-era models, name the file to copy as the Claude for Sheets workbook template.